OpenTelemetry events answer organization-wide questions about a plugin that an organization has rolled out to its Claude Code users. Claude Code is Anthropic's command-line coding tool, and a plugin is a package people add once that can hold skills, an MCP connector, commands and agents. These events belong to the internal Claude Code rollout case, alongside measuring the plugin's context cost and whether it is used.